A startup founder has two weeks to get his reporting bot talking to a customer's Model Context Protocol (MCP) server with no one logging in. He has read that signed tokens are the preferred method, but he cannot spend the sprint settling open details.

The MCP proposal SEP-1046, created on 2025-07-23, anticipated this pressure for the OAuth client credentials flow. It expected that implementers who needed to ship as soon as possible would most likely use client secrets, which were widely supported at the time and allowed via HTTP Basic authentication. The JWT Assertion pattern (RFC 7523) was recommended and represented the longer-term direction, though the proposal did not specify JWT contents or JWKS URI discovery. He can ship with a client secret and plan for JWT Assertions later, after confirming requirements in the current MCP specification.